To see whether CI is passing on a pull request opened from a Claude Code session in Claude Desktop, look at the session details panel, the set of cards beside the chat. The pull request and its check status are shown on the **Changes** card. Opening **⋯** next to the title there reveals the **Auto-fix** and **Merge when ready** options. The earlier layout of the Code tab uses a different entry point: after a pull request exists, its status bar has a **CI** control to click.